# Which Headers Go with Which Request? A Guide for Managed Agents over Raw HTTP

Scripts for Claude Managed Agents (beta) often define one shared header set: `Content-Type: application/json`, `x-api-key`, `anthropic-version: 2026-10-21` and `anthropic-beta: managed-agents-2026-04-01`. That set suits agent and session calls, but requests to `/v1/files` on Claude Platform use shorter lists. Choose by the job.

**Listing agents or deleting a session?** Send the full shared set, beta header included. The calls are `GET https://api.anthropic.com/v1/agents` and `DELETE https://api.anthropic.com/v1/sessions/$SESSION_ID`.

**Uploading a file?** Send only the key and the version. The file travels as a form field called `file`, so the JSON `Content-Type` header is left out, and so is `anthropic-beta`:

```bash
curl -X POST https://api.anthropic.com/v1/files \
  -H "x-api-key: $ANTHROPIC_API_KEY" \
  -H "anthropic-version: 2026-10-21" \
  -F "file=@path/to/file.txt"
```

**Finding the files tied to a session?** Three headers apply: key, version and the Managed Agents beta. The URL is `https://api.anthropic.com/v1/files?scope_id=$SESSION_ID`, where `scope_id` holds the session's ID.

**Downloading one of those files?** Return to key and version alone, request `https://api.anthropic.com/v1/files/$FILE_ID/content`, and save the result with `-o downloaded_file.txt`.

| Request | `x-api-key` and version | `anthropic-beta` | JSON `Content-Type` |
|---|---|---|---|
| List agents | yes | yes | yes |
| Delete session | yes | yes | yes |
| Upload file | yes | no | no |
| List files by `scope_id` | yes | yes | no |
| Download file content | yes | no | no |

Among the three file requests, the session-scoped listing is the one that carries the beta header.